**Am I right that Claude Managed Agents won't accept "none" for every `web_fetch` URL source at once?**

You are right. In the Claude Managed Agents beta API, `BetaManagedAgentsWebFetchURLSourcesParams` is the object that sets which sources contribute URLs the `web_fetch` tool may fetch. It has three keys, and setting all three to "none" is rejected. The value "none", the string form of `{"type": "none"}`, means that a source contributes no fetchable URLs. To avoid this rejection, at least one key has to hold something other than "none". Each key defaults to "all", so leaving a key unset is one way to stay clear of the rejected combination, though "all" lets every URL from that source be fetched.